Nobody at a comic-book distributor picked a model service when they installed the server for their stock-counting agent. Now the network engineer wants to know where the model traffic goes and why the requests grow during long jobs.

In self-hosted Claude Managed Agents, the service that answers the server's model calls is called the inference provider. The default is the Claude API, so this installation connects directly to Anthropic. That direct connection exists only when the Claude API is the provider, and you can configure another one.

The growth comes from what a model call holds: the conversation so far, including prompts, tool inputs, and tool results. When the agent reads a long stock list with a tool, that result becomes part of the conversation sent on later calls. Switching providers changes who receives the conversation, and the new provider gets the same kinds of content.